Something odd shows up in a meeting-notes app: Claude Opus 5.6 keeps returning exactly three action items, each due on a Friday. The instructions mention neither the count nor the day. The developer rereads the sample outputs in the prompt and finds that all of them list three tasks with Friday deadlines.

This is a pitfall of few-shot prompting, the practice of steering output by including examples. Current Claude models (Claude 4.6 and later, and Claude Haiku 4.5) can pick up unintended patterns when the examples don't vary enough. The remedy is a diverse set whose members differ from one another and cover edge cases.

For this app, the developer rewrites the set, staying within the recommended 3–5 examples: one meeting with a single task, one with six, one whose tasks have no deadline, and one that produced no action items at all.